**`messages` as the place for new instructions and tool changes**

`messages` can carry an added instruction or a change to the available tools while the `system` and `tools` parameters stay as they are. This matters after Claude API compaction (beta header `compact-2026-09-04`) on preserved-thinking models such as `claude-fable-5-2`, where thinking in kept turns, the turns following the compaction block, depends on those two parameters staying constant. Append the change to `messages` so that it lands after the kept turns. A `role: "system"` message put before or between them invalidates all kept thinking after it.